**New to this repo. When I run the Chat SDK × Claude Managed Agents quickstart on my laptop, am I right that I don't need a separate frontend server?**

Yes, that's right. In the quickstart at `managed-agents/chat-sdk` in anthropics/claude-quickstarts, `src/main.ts` is the local Node host, and it serves the chat page and the API core from one process. The API core is the platform-neutral set of `/api` routes defined in `src/app.ts`; `src/main.ts` is the piece that hosts them locally alongside the page. Once setup is complete, start the app and open `http://localhost:3000`:

```bash
npm run dev
```

The chat UI comes from the same port as the API, which is `3000` unless you set `PORT`.